**First run of the Claude Managed Agents cookbooks**

Getting the Claude Managed Agents cookbooks running takes three steps: put a Claude API key in the environment variable `ANTHROPIC_API_KEY`, start Jupyter with the recommended notebook open, and execute each cell in order, beginning at the top. Managed Agents is the runtime Anthropic hosts for agents that keep state and use tools. The notebook that the getting-started instructions point to is `data_analyst_agent.ipynb`, found in `managed_agents` inside the anthropics/claude-cookbooks repository on GitHub.